Omar teaches high school chemistry and keeps years of lab handouts, quizzes and unit plans in one large Claude project. Many of the files mention titration. He wants five review questions drawn from one particular handout, and a general request such as "write titration questions" leaves Claude with many candidate files.

His project is RAG-enabled. Retrieval augmented generation (RAG) means Claude uses a project knowledge search tool to pull the most relevant material from uploaded documents. When asking a question in such a project, Omar can reference a specific document by name, which helps Claude focus its search. A better request reads: "Using the handout named Acid-Base Titration Lab, write five review questions." RAG for projects is available on Pro, Max, Ultra, Team, and Enterprise plans, and it activates automatically as project knowledge approaches or exceeds the context window limit.